Someone opening a law school clinic's communications log for a case sees the newest entry first, since entries are added at the top. Above them is a header with the case name, case ID, client name, the date opened and the line "Append-only. Most recent at top." That header is generated whenever no log exists yet at the case's path:

```
~/.claude/plugins/config/claude-for-legal/legal-clinic/client-comms/[case-id]/log.md
```

The file is created and maintained by `/client-comms-log`, a skill of the legal-clinic plugin in Anthropic's GitHub repository anthropics/claude-for-legal.